Rahul Sengottuvelu, Ramp's CTO, argued on Office Hours with Boris Cherny that it is very important to understand the boundary where models break. His reason was practical: the problems at that boundary are the ones Ramp wants its people to try "when the next Fable comes out or the next release comes up." He made the point right after describing hard tasks he had given Fable in Ramp's monolithic Python codebase, namely fixing import cycles and making the app lazy.